Switching reminder formats does not get around one model's caveat in Claude API tool loops. A developer might attach a trailing `text` block behind the `tool_result` blocks, or might use a turn-scoped system message (`clear_at: "next_user_message"`, beta `mid-conversation-system-clear-at-2026-08-21`). Sent after each tool result, either kind can go unheeded on Claude Sonnet 5.5. On that model, do not send a reminder of either type following every tool result.